**Q: Search-tool agent on Opus 5.6 pulls in whole documents to answer one-line questions. Prompt fix?**

On some tasks with search or document tools, Claude Opus 5.6 can read more than Claude Opus 5.5 does, and sometimes more than the task needs. If you see this in non-coding work, put this text at the start of your system prompt:

```text
Keep each tool output small. Use narrow search terms and print only the few lines or the one section you need. Widen only if the first look misses. The reader sees only your final answer, not your research, so anything you found and left out is lost to them.
```

The text isn't recommended for coding. It slightly lowered scores on web research and workflow evaluations in Anthropic's testing, so check quality on your own tasks.